**Authenticated calls from an agent on a self-hosted environment**

To let an agent use a secret when its Claude Managed Agents (beta) session runs on a `self_hosted` environment, you have two routes: MCP credentials, or a custom tool that runs on the host side. Substitution at the network edge is not an option yet, because the sandbox's outbound traffic leaves through your network and not Anthropic's. The feature that relies on such substitution, the vault `environment_variable` credential, works in `cloud` environments.